Before leading colleagues through an AI fluency workshop, a facilitator needs a framework to work from, guardrails, and sound judgment about using AI in their own work. All three come from one place: the 4D Framework, the guardrails and that practical judgment are what AI Fluency for pK-12 Educators gives its learners. Claude Academy's follow-on course, AI Fluency for pK-12 Train the Trainer, relies on this groundwork and extends it toward training others.